**Chat and Cowork unified: old and new session definitions**

Chat and Cowork unified chats received a new session definition in the Claude Enterprise Analytics API on November 20, 2026. Under it, a session begins the first time on a UTC day that Claude successfully runs a Bash command, creates a file, or edits a file in the chat, and it closes when that UTC day ends. The earlier definition depended on a move into a Cowork cloud session, a sandbox where Claude runs code. After such a move, the chat counted as a session, on later days too. Uploading some types of files could trigger the move.